**Q: When Claude Tag queries Datadog, I figured the API key gets placed inside Claude's sandbox so it can make the request. Is that how it works?**

No. For the Claude Tag Datadog connector, the credential is added to requests by the Agent Proxy, which injects it at the network boundary, outside the sandbox. The credential in question is the one an admin entered in the connect form under Organization settings > Claude Tag > Claude's connectors: the Datadog API key and Application key created under a service account for Claude's own use.